Refusing a manual Bundle attachment on a channel doesn't ensure that Claude lacks the Bundle's access there. Claude Tag read-only mode refuses that attachment for Bundles other than the on-call Bundle and a channel's own Bundle, but a person can reach the same access by applying the Bundle across many channels at once. The feature that does this is a channel rule, and the mode doesn't cover it. Organizations on the Claude Tag API (beta, Claude Enterprise only) therefore can't treat the mode as a full lock on Bundle access.